Because a skill's description serves as its trigger signal, contributors to Claude for Financial Advisors are told to keep it short. The `description` sits in frontmatter next to `name`, matching what the plugin's existing skills use. Material that supports the skill is placed in `skills/<skill-name>/templates/` or `skills/<skill-name>/references/`, and the skill itself, frontmatter included, is written in `skills/<skill-name>/SKILL.md`.